# Why prompts need an audit after a Claude model upgrade

A system prompt carries habits from the model it was first written for. On Claude Platform, a prompt audit means rereading that prompt against the model now being run and taking out patterns left over from the earlier one. It belongs with the levers that cut spend without giving up quality.

Anthropic measured the effect on a set of 44 support tickets that it constructed, with deterministic grading, in early August 2026. The tickets ran under six system prompts. Each started from the same clean prompt and added one pattern common in prompts written for Claude Opus 4.8 and Claude Sonnet 4.6. Three cases were compared: the older model, the newer model on the unchanged prompt, and the newer model after the audit.

The Opus migration showed the largest effect. Prompts written for Claude Opus 4.8 cost 36% more per ticket once they ran unchanged on Claude Opus 5, and the extra spend bought no accuracy. Auditing them lowered the cost per ticket on Claude Opus 5 by 14% relative to the unaudited prompts, and the share of tickets resolved correctly climbed from 92% to 97%. The 95% confidence interval on that gain runs from 3 to 8 points.

Two short instructions were notably expensive on Claude Opus 5. Deleting "verify twice" reduced the cost per ticket by a third, and deleting "be maximally thorough" reduced it by nearly the same amount.

On the move from Claude Sonnet 4.6 to Claude Sonnet 5, the benefit appeared in cost alone. The audit took 14% off each ticket, while the accuracy differences stayed within noise.